**Can I ask for just the telemetry destinations that apply to a couple of my workspaces?**

You can, with the optional `workspace_ids[]` query parameter on the Claude API's beta `GET /v1/organizations/telemetry_destinations` endpoint. Send workspace IDs (they look like `wrkspc_...`) under the name `workspace_ids[]`, up to 100 of them in one request.

The match is "at least one": a destination is returned if it covers any of the workspaces you list, and it doesn't need to cover all of them. An ID that isn't one of your organization's workspaces matches nothing.

In this example, `$WORKSPACE_ID` holds a `wrkspc_...` ID:

```bash
curl -G https://api.anthropic.com/v1/organizations/telemetry_destinations \
    --data-urlencode "workspace_ids[]=$WORKSPACE_ID" \
    -H 'anthropic-version: 2026-10-21' \
    -H "Authorization: Bearer $ANTHROPIC_API_KEY"
```